There is no workspace switch for keeping inference in the United States on Claude Models on Google Cloud (Anthropic managed), because a workspace's geo settings there can be read but not changed. The choice is made in the request. Suppose an application sends two calls and only the first carries `inference_geo` with the value `"us"`. That first call gets US-only inference at a 1.1x price, and the second uses the default, `"global"`.